Every Monday, Chen downloads the full list of her engineering firm's Plugin collections and deletes spreadsheet rows by hand until only the company-owned ones fed from GitHub remain.

List Plugin Marketplaces in the Plugins API can do that narrowing itself with two query parameters. `owner_type` takes `organization` for the organization's marketplaces or `user` for members' personal ones. `source` takes `manual` for marketplaces whose Plugins are uploaded, or `github`, `gitlab` or `public_git` for those synchronized from a Git repository.

```bash
curl 'https://api.anthropic.com/v1/organizations/plugin_marketplaces?owner_type=organization&source=github' \
    -H 'anthropic-version: 2026-10-21' \
    -H "Authorization: Bearer $ANTHROPIC_API_KEY"
```

The value `directory` stands for Anthropic's own catalog, which this endpoint never lists. Chen's firm is a Claude Enterprise organization, the only kind the Plugins API serves; Claude Platform (Claude Console) organizations and those with HIPAA readiness enabled are excluded.